Wen, a DevOps engineer, is setting up the legal team's weekly launch scanner. The instructions list addresses for several trackers, but his company plans its work in only one. He wonders whether he must supply them all.

He does not. Launch Radar, the Claude Managed Agent template in anthropics/claude-for-legal, is deployed by exporting an API key and MCP URLs (the addresses of the connectors to outside tools), then running a script:

```bash
export ANTHROPIC_API_KEY=sk-ant-...
export LINEAR_MCP_URL=... ATLASSIAN_MCP_URL=... ASANA_MCP_URL=... GDRIVE_MCP_URL=...
../../scripts/deploy-managed-agent.sh launch-radar
```

The README says to set only the MCP URLs for the trackers actually in use. The orchestrator and the `tracker-reader` worker, which reads the tickets, skip any MCP that isn't configured. If Wen's team uses only Linear, he can leave `ATLASSIAN_MCP_URL` and `ASANA_MCP_URL` unset.